**We're a Claude Enterprise organization, and I assumed all our Claude Security projects came over to the new version when the old one shut down. That's right, isn't it?**

Not necessarily. When the earlier version of Claude Security was retired, as announced in the Claude changelog on November 23, 2026, most projects in Claude Enterprise organizations had moved automatically to the latest version. Most is not all: some projects were left behind, and projects you had archived are among those that were not moved. Archived projects are not the only ones that may be missing, so compare your full project list with what appears in the latest version. If a project hasn't moved, Anthropic directs customers to contact their account team.